In a planning meeting for a board-game rules assistant, one developer proposes letting the server remember each chat so the app uploads less. A teammate asks whether that would change how data is handled for the company's other Claude features.

The proposal matches message threads, a beta feature used by calling `/v1/messages` with the `thread` parameter and the beta header `message-threads-2026-08-12`, on a supported model such as `claude-haiku-5-5`.

The answer has two parts. Message threads are not eligible for zero data retention (ZDR): the API holds the conversation, system prompt and tools in memory, encrypted, and deletes them no more than 1 hour after the thread's last use. However, using message threads does not affect the organization's use of other ZDR eligible features on Claude Platform.

The team can therefore record requests with `thread` as not ZDR eligible and leave its entries for other features unchanged.